**Why a bare Windows PC ignores the chosen SSH client**

Owen set `sshTransport` to `system-openssh` for his accounting firm's developers. One new Windows PC has only Git for Windows, in its `Program Files` location, and Claude Desktop there behaves as if the setting didn't exist.

This is expected when a Windows device meets three conditions: no `sshClientPath` is set, there is no usable OpenSSH client, and no `ssh-keygen.exe` is on the user's `PATH`. Claude Desktop then uses its built-in SSH client for SSH remote sessions, whatever `sshTransport` says.

The built-in client needs `ssh-keygen` for its host key check. Claude Desktop 6.6395.0 or later runs the `ssh-keygen.exe` that Git for Windows installs in `Program Files\Git\usr\bin`, if there is one. The full fix is to install Win32-OpenSSH 9.4 or later, confirm that `ssh-keygen.exe` is on the user's `PATH`, and quit and reopen Claude Desktop.